A technical lead, Adaeze, has asked a new hire to add a reusable "format this document" instruction to the team's Python Model Context Protocol (MCP) server. The new hire asks what order to do things in and what happens when an application uses it.

The feature is an MCP prompt, a set of user and assistant messages offered to clients. Its workflow has five parts:

1. Write and evaluate a prompt relevant to the server's functionality.
2. Define the prompt in the MCP server using the `@mcp.prompt` decorator.
3. Clients can request the prompt at any time.
4. Arguments provided by the client become keyword arguments in the prompt function.
5. The function returns formatted messages ready for the AI model.

The first two parts are the new hire's authoring work, and the last three describe use at run time.